**Design note: laying out Workload Identity Federation across namespaces and clusters**

A team runs workloads that call the Claude API from two self-managed Kubernetes clusters, with two namespaces in each. They authenticate through Workload Identity Federation (WIF), in which a pod exchanges its projected service account token for an Anthropic access token. Three kinds of resource are involved: a federation issuer represents the token signer, a federation rule states which tokens qualify, and an Anthropic service account is the rule's target.

**Issuers: one per cluster.** Both clusters report the issuer URL `https://kubernetes.default.svc.cluster.local`, typical of kubeadm and unreachable from the public internet, so their JWKS signing keys are registered in `inline` mode. Because the URL is shared, each cluster's JWKS is registered as its own federation issuer, and every rule is bound through `issuer_id` to that one issuer only.

**Rules and service accounts: separate per namespace.** Every namespace receives a distinct federation rule and a distinct Anthropic service account. Stretching one rule over several namespaces is avoided.

**Subjects: fully pinned.** Each rule's `subject_prefix` holds the complete `system:serviceaccount:<namespace>:<name>` string with no `*` at the end, for example `system:serviceaccount:inference:inference-worker`. The shortcut `system:serviceaccount:*` was rejected: it matches all service accounts in a cluster and would let any pod there obtain a federated Anthropic token.

**Operations: key rotation.** Inline keys are the team's responsibility to maintain. A mismatch between the registered JWKS and the cluster's keys is the most common Kubernetes-side reason for failed exchanges. The runbook says to run `kubectl get --raw /openid/v1/jwks` after a signing key rotation and update that cluster's issuer with the new keys.